**Q: If I delete my Claude account and change my mind next week, can Anthropic bring it back? I figured there'd be some way to undo it.**

No. Deleting a Claude account is permanent, and the account can't be recovered afterward. Once the deletion goes through, you no longer have access to your conversations, your projects, your account information or any other data saved in the account. Check now whether the account holds anything you'd miss. If it does, export your Claude data on web or desktop first, and only then delete the account.